An on-call engineer notices that the app-building agent her team is testing seems to have stopped making progress, and she wants to end the run. For a stuck agent or stale session in Anthropic's archived riv2025-long-horizon-coding-agent-demo, the first place to look is the SSM parameter `/claude-code/session-id`, which shows the current session.

With that ID in place of `xxx`, she can stop the session:

```bash
make stop-session SESSION_ID=xxx
```

The broader option clears everything:

```bash
make reset
```

That command also deletes the `agent-runtime` branch locally and remotely, closes open `agent-building` issues and empties the S3 screenshots and previews buckets. A lack of commits early in a run may not mean the agent is stuck, since the repository's CLAUDE.md notes that it takes 20-30 min before its first commit.